**Claude Code doesn't follow our repo's conventions. Do I have to restate them in every prompt?**

No, write them down in a `CLAUDE.md` file. Begin by running the `/init` command in Claude Code:

```
/init
```

This generates `CLAUDE.md` from your repository. Then edit the file and add three kinds of team knowledge: your conventions, your test commands, and any directories that should be avoided. The generated file is the starting point, and those additions are the second half of the fix. Anthropic's Claude Code champion kit recommends this two-step answer when someone complains that the tool does not understand their codebase's conventions, and it points to the CLAUDE.md documentation for further reading.